Anthropic's Pricing page and Cost Optimization page are the two references for figures in a Claude API cost audit. The Pricing page supplies per-model rates and multipliers. The Cost Optimization page supplies current measured expectations and the starting-model recommendation. Both are fetched before any dollar amount, multiplier or published figure is written into an audit report or into code. The report records which pages were fetched and when, and cites the relevant page beside each figure taken from it. Rates or figures recalled from memory, for any Claude model, do not count as a source.